While building a reference binder for a legal clinic, a law librarian finds a tidy list of Illinois statutes and federal rules inside the Claude for Law School Clinics plugin and asks whether she can copy them as checked authority. She cannot treat them that way. The plugin's Illinois plausibility-bands file, `legal-clinic/references/plausibility-bands/IL.md`, which lists typical deadline ranges, states that every citation in it is `[model knowledge — verify]`. That status covers each citation in the file, state and federal alike. It changes only when a citation has been replaced with one of two things: a source retrieved through a connector, or a source that the clinic's supervisor provides. Before an entry such as 735 ILCS 5/13-202 or FRCP 12(a) goes into her binder, it needs verifying, unless it has already been replaced in one of those ways.